An organization's network needs to allow both `hcaptcha.com` and `*.hcaptcha.com` for members to sign in to the Claude for Microsoft 365 add-in with their Claude accounts through the Enterprise Admin Console setup. Sign-in opens a browser page, and claude.ai runs a browser check there. When that check can't complete, the member sees "We couldn't verify your browser", and allowing those two domain entries is the fix for that message.